**We have a Claude Enterprise plan, so `group_by` on project should just work for us, right?**

The plan is one of two conditions. Grouping a Usage and Cost Analytics API report by project or by project tag is available only to Claude Enterprise organizations that also have access to project tags, the labels that an organization puts on its claude.ai projects. That access requirement applies even when you group by `claude_project_id` alone and never touch a tag. Both groupings are in beta, under the beta header `analytics-usage-cost-2026-08-24`. Confirm that your organization has project tag access before building on these reports. A Claude Console organization can't use either grouping and should break down cost by workspace with the Usage and Cost Analytics API.